**Q: Our repo has a TypeScript web backend, a C# worker and some Python scripts. All three need to reach Claude through Google's Agent Platform. Which package goes in each?**

**A:** Each of those languages needs a single install command to get the Anthropic SDK client for Claude Models on Google Cloud (Google managed).

For the TypeScript backend:

```bash
npm install @anthropic-ai/vertex-sdk
```

For the C# worker:

```bash
dotnet add package Anthropic.Vertex
```

For the Python scripts:

```bash
pip install -U "anthropic[vertex]"
```

Notice that Python installs the `anthropic` package with a `vertex` extra in square brackets, whereas the TypeScript and C# commands name packages with "vertex" in the package name itself. The client is `AnthropicVertexClient` in C# and `AnthropicVertex` in Python.